**Long Context in Claude Sonnet 4: What One Million Tokens Holds**

A model's context window is the amount of material, counted in units of text called tokens, that it can take into account in one request. On August 12, 2025, Anthropic announced that Claude Sonnet 4 supported up to 1 million tokens of context on the Anthropic API, a 5x increase over its previous window. To give a sense of scale, Anthropic said that a single request could carry an entire codebase with over 75,000 lines of code, or dozens of research papers.

The announcement named three kinds of work that the larger window makes possible.

The first is large-scale code analysis. A developer loads a whole codebase, with its source files, tests and documentation. According to Anthropic, Claude Sonnet 4 can then understand the project's architecture, identify dependencies that cross from one file to another, and suggest improvements that account for the complete system design.

The second is document synthesis. Here the input is an extensive set of documents, such as legal contracts, research papers or technical specifications. Anthropic described analyzing relationships across hundreds of documents while maintaining full context.

The third is context-aware agents. These agents keep their context across hundreds of tool calls and multi-step workflows. Anthropic said that developers can include complete API documentation, tool definitions and interaction histories without the agent losing coherence.

What fills the window differs in each case: code and its supporting files in the first, a collection of documents in the second, and reference material plus a record of past interactions in the third.